A bookkeeping agent fires off every tool request from Claude at the same moment. Balance lookups are fast this way, but two ledger updates occasionally collide and leave a wrong total. The developer is tempted to run everything one at a time and accept the delay.

Parallel tool use in the Claude API lets one response contain several tool calls and leaves the execution strategy to the application, so the choice can follow what each tool does. Independent, read-only operations are usually safe to run in parallel, which lowers latency. Tools that have side effects, share state, or depend on ordering might be better run sequentially.

For the bookkeeping agent, that suggests a split. Balance and invoice lookups only read data, so they run concurrently, for example with `asyncio.gather`. Ledger updates change shared records, so they run one after another. All results still return together in the next user message.